**I want to check what Claude Code fast mode is costing me, but I honestly don't remember how I logged in. Where do I start?**

Run `/status` first, because the place where fast mode spend shows up depends on your sign-in method. Look at which row it displays:

- A `Login method` row with a value such as `Claude Max account` means you signed in with a Claude subscription. Fast mode is then paid from usage credits.
- An `API key` row in its place means your requests bill to a Claude Console organization. That organization pays for fast mode along with the rest of its API usage, visible on the Console Usage and Cost pages.